A place "among top-tier AI coding agents" is how an Anthropic customer case study characterized a task completion success result of 53%+ achieved with Claude, whose model version goes unstated. It appears alongside benchmark gains in documentation generation and refactoring. All of those numbers came from internal benchmarking at JetBrains, the IDE company behind the Junie coding agent.